**Worked example: preparing an Agent Skill for sharing**

A developer has drafted an Agent Skill, a set of instructions in `SKILL.md` that Claude loads when relevant. It helps Claude file GitHub issues through an MCP (Model Context Protocol) server. The draft reads:

```markdown
---
name: Issue_Helper
description: Helps with issues.
---
Use create_issue to create issues.
```

She starts with `name`. The field admits only lowercase letters, numbers and hyphens, so the capitals and underscore are invalid. The replacement, `issue-helper`, sits far below the 64-character ceiling, and she confirms it contains neither XML tags nor reserved words.

The `description` passes validation, being non-empty, free of XML tags and well short of 1,024 characters. It is still too vague. A good description is specific, carries key terms, and covers both what the Skill does and when it applies.

The body has a bare tool name. Claude might fail to find a tool that lacks its server prefix, particularly with multiple MCP servers available, so she adds `GitHub`, the server that holds `create_issue`.

```markdown
---
name: issue-helper
description: Creates GitHub issues from bug reports. Use when the user asks to file or log a bug as a GitHub issue.
---
Use the GitHub:create_issue tool to create issues.
```

Testing comes last. She writes three evaluations, the minimum expected before sharing, and tries the Skill on Haiku, Sonnet and Opus. She also runs it on real usage scenarios, using actual bug reports. Because she works with a team, she gathers their feedback and incorporates it before release.